**Q: I've run oncall for years and don't take a diagnosis on faith. How should we vet the investigations that claude-tag-oncall produces?**

The claude-tag-oncall README advises using `incident-investigate`, the plugin's triage and investigation skill, on real incidents and alerts with a person working alongside it. Start in incident channels. In the team's monitoring channel, use it by replying under whatever raised the issue, which may be an alert bot's post or a person's own report. Each finding includes a query or link, and the person should run it and compare it against what they would have checked themselves. The person then lets the skill carry out the fixes they confirm.